A desktop task such as saving a cat picture can be sent to Claude Opus 5.6 (`claude-opus-5-6`) with more than mouse and keyboard control. The usual pairing for the computer use toolset, `computer_toolset_20260801`, is the text editor tool and the bash tool. In the Python SDK, those two entries each carry a `name`, while the toolset entry has only a `type`:

```python
client = anthropic.Anthropic()

response = client.messages.create(
    model="claude-opus-5-6",
    max_tokens=1024,
    tools=[
        {"type": "computer_toolset_20260801"},
        {"type": "text_editor_20250728", "name": "str_replace_based_edit_tool"},
        {"type": "bash_20250124", "name": "bash"},
    ],
    messages=[{"role": "user", "content": "Save a picture of a cat to my desktop."}],
)
```